**Managing sending domains in Mailtrap through Claude**

Listing, fetching, creating and deleting are the four operations on sending domains that an AI assistant has tools for in the Mailtrap plugin, a Model Context Protocol (MCP) server in the Claude marketplace. Creating a domain falls to `create-sending-domain` and deleting one to `delete-sending-domain`. For looking domains up, Mailtrap's server offers `get-sending-domain` and `list-sending-domains`.